**How much accuracy did Claude Fable 5 lose at `low` effort on research-type work, and what did it save?**

In Anthropic's measurements, Claude Fable 5 at `low` effort gave up 1 to 3 points and cut the cost per task by a third to a half. Effort is a per-request setting on the Claude API that trades cost for intelligence.

The result covers four benchmarks: WideSearch, DeepWideSearch, BrowseComp and GDPval. WideSearch consists of broad web-research tasks, and GDPval consists of knowledge-work deliverables graded against rubrics. The figures belong to Claude Fable 5 on those four benchmarks, and the quality cost of lower effort depends on the task and the model. Test `low` on your own tasks before adopting it.